**How to turn on and start Design and Slides in Claude Desktop with a third-party provider**

These steps apply to the Design and Slides beta, announced November 19, 2026, for organizations whose Claude Desktop runs through a provider they configure. Design produces designs such as wireframes, and Slides produces slide decks.

**Step 1: an admin enables the features.** Neither feature is available until an admin acts, since Design and Slides both start switched off. The admin turns on Artifacts first. After that, the admin turns on Design, Slides, or both for the organization.

**Step 2: add a design system, if Claude should follow one.** This step is optional and has its own version requirement: Claude Desktop 5.11492.0 or later. On those versions a design system can reach Claude in either of two ways. A user can add one on their own computer, or an admin can publish one as a plugin.

**Step 3: start the work.** A user has two direct ways in. One is to open the Artifacts page. The other is to type a command. For a design, the command is:

```
/design
```

For a slide deck, it is:

```
/slides
```

The commands are not mandatory, because Claude can also choose either type on its own.

**If something is missing.** When a user cannot start a design or a deck, check whether an admin has turned on Artifacts and then the specific feature, Design or Slides. When Claude is expected to follow a design system, confirm that the installed Claude Desktop is at version 5.11492.0 or newer.